The program identifier `anthropic-efs-platform` names the Enterprise Frontier Safeguards (EFS) platform program on Amazon Bedrock. Passing it with `--opt-in enabled` to the AWS CLI command below enrolls a company's AWS account as a platform. This step comes after Anthropic has approved the company's application.

```bash
aws bedrock put-trusted-access-program-account-enrollment \
  --program-identifier anthropic-efs-platform \
  --opt-in enabled \
  --region us-east-1
```